# Troubleshooting: Get Skill Returns HTTP 400

**Applies to:** the Claude API's Get Skill endpoint, `GET /v1/skills/{skill_id}`, which retrieves one skill and sits in the beta section of the API reference.

**Symptom:** the request to fetch a skill fails, and you need to know which error occurred.

**Step 1: Read the error code in the body.** Get Skill has two specific error codes, and both arrive with HTTP status 400:

- `claude_code_key_creator_not_member`
- `organization_on_hold`

Since the two share a status, the number 400 can't tell you which one you received. The code is the value of `error.details.error_code` in the response body, so print the body and look there.

**Step 2: Allow for other errors.** These two codes aren't the only possible failures. Get Skill can also return the general HTTP errors that any Claude API method can return.

**Step 3: Compare your call with the reference request.** For the Claude API, the request looks like this:

```bash
curl https://api.anthropic.com/v1/skills/$SKILL_ID \
    -H 'anthropic-version: 2026-10-21' \
    -H "Authorization: Bearer $ANTHROPIC_API_KEY"
```

Confirm that the shell variables `SKILL_ID` and `ANTHROPIC_API_KEY` are set, and that the key follows the word `Bearer` in the `Authorization` header.

**Step 4: Check the header names.** The endpoint lists three headers, and each is marked optional:

| Header | Type |
|---|---|
| `anthropic-version` | string |
| `anthropic-beta` | array of AnthropicBeta values |
| `anthropic-workspace-id` | string |

The reference request above sends only the first of the three, with the value `2026-10-21`. It includes neither `anthropic-beta` nor `anthropic-workspace-id`.